AWS customers have three routes to schema-enforced tool inputs from Claude: Amazon Bedrock, Amazon Bedrock (bedrock-runtime), and Claude Platform on AWS. Google Cloud customers have two, since Claude Models on Google Cloud comes in Anthropic managed and Google managed forms. Microsoft Foundry and the Claude API itself complete the set. On all seven, the capability is strict tool use (`strict: true` on a tool definition), and its status is stable.